**Claude Cowork's org-wide off switch**

Claude Cowork has an org-wide off switch: one toggle in Organization settings disables connectors for every user at the same time, active sessions included. Enterprise plans add two narrower options on the same control surface. RBAC (role-based access control) can pull access from specific groups while others keep running, and per-connector controls can disable write operations on a specific integration without touching the rest of the deployment. Anthropic Deputy CISO Jason Clinton writes in his CISO guide to agentic AI that the right incident response plan maps out all three layers before they are needed.